**Q: I want to try `/security-review`. Is there any prep, like updating something first? I've never updated Claude Code myself.**

The preparation is to have Claude Code on the latest version. Never having updated it yourself is normal, because Claude Code keeps itself up to date automatically so that you have the newest features and security fixes. If you would like to update manually before your first review, run:

```
claude update
```

After that, open a Claude Code session in your project directory and run `/security-review` to have Claude analyze the codebase for potential security concerns.